**Q: Our repo's checked-in settings have `defaultMode: "bypassPermissions"`. I expected Claude Code cloud sessions to pick that up, but they start in a different mode and show no error. What's going on?**

Cloud sessions don't honor `defaultMode: "bypassPermissions"` from your settings files, and they ignore `defaultMode: "dontAsk"` in the same way. The setting is ignored silently, which is why you saw no error, and the session starts in the permission mode shown in the mode dropdown instead.

As a result, a repository's checked-in settings can't start a cloud session in bypass-permissions mode. Look at the mode dropdown to see which permission mode your cloud session will begin in.